Two senior engineers at a small game studio disagree about their matchmaking service. Leila wants a technology that nobody on the team has used, and Ben wants the familiar option so that they can ship sooner. Their manager needs a fair way to compare the proposals.

The fifth step in the system-design skill of Anthropic's Engineering plugin is Trade-off Analysis. Its instruction reads: "Every decision has trade-offs. Make them explicit." The skill lists five things to consider: complexity, cost, team familiarity, time to market and maintainability.

Since every decision carries trade-offs under this view, neither proposal is treated as free of drawbacks. The manager can have both options written out against all five considerations. Ben's case rests on team familiarity and time to market, and Leila's case would need stating in the same terms, including complexity, cost and maintainability.